A two-person startup making a language tutoring app is planning its launch. Mei, who handles the backend, wants to run the speed option on Claude Opus 5.5 and needs to know whether their API account comes with any request allowance for it, given which level of account they are on.

Anthropic's changelog covers this. When fast mode for Claude Opus 5.5 left research preview, the Start, Build, and Scale usage tiers each got a default fast mode rate limit for Opus 5.5. A rate limit caps how much an account can send, and each of those three tiers has a default one for this mode and model. If Mei's account is on Start, Build, or Scale, that default applies to it.

The same announcement removed the need to request access, so Mei can use fast mode on Opus 5.5 without applying first.